**Which Claude accounts skip the five-hour reset**

Paid Claude plans generally include a session limit that starts with your first message and resets five hours later, so heavy use can mean waiting for that window to end. One kind of account is free of this five-hour limit: a verified account on the Ultra plan. The word "verified" is part of the condition, since the exception is stated for verified Ultra accounts.